**How to hand a JWT-SVID to the Claude API Go SDK through Workload Identity Federation**

Under Workload Identity Federation (WIF), your workload proves who it is to the Claude API with a short-lived token from an identity provider that you bring. The kind of token follows the provider. Okta contributes a service application identity, a self-managed Kubernetes cluster contributes a projected service account token, and SPIFFE or SPIRE contributes a JWT-SVID, a signed JWT that names the workload's SPIFFE ID. These steps cover the SPIFFE case in Go, with a federation issuer and rule already registered.

1. Open a JWT source from the SPIFFE Workload API with the `go-spiffe` library.
2. Write a function that fetches a JWT-SVID for the audience `https://api.anthropic.com`.
3. Pass that function and your federation IDs to the client.

```go
source, err := workloadapi.NewJWTSource(ctx)
if err != nil {
	panic(err)
}
defer source.Close()

fetchJWTSVID := func(ctx context.Context) (string, error) {
	svid, err := source.FetchJWTSVID(ctx, jwtsvid.Params{Audience: "https://api.anthropic.com"})
	if err != nil {
		return "", err
	}
	return svid.Marshal(), nil
}

client := anthropic.NewClient(
	option.WithFederationTokenProvider(fetchJWTSVID, option.FederationOptions{
		FederationRuleID: os.Getenv("ANTHROPIC_FEDERATION_RULE_ID"),
		OrganizationID:   os.Getenv("ANTHROPIC_ORGANIZATION_ID"),
		ServiceAccountID: os.Getenv("ANTHROPIC_SERVICE_ACCOUNT_ID"),
		WorkspaceID:      os.Getenv("ANTHROPIC_WORKSPACE_ID"),
	}),
)
```

4. If the exchange fails with a `401` `authentication_error` and the message `Authentication failed`, open the authentication history page in the Claude Console. The response itself is opaque, and that page shows the deny reason. On the SPIRE side, the most common cause is that SPIRE Server's `jwt_issuer` differs from the URL registered as the federation issuer.

WIF has more configuration surface than these four IDs. Its environment variables, the validation rules, profile configuration and the errors it can produce are all specified in the WIF reference.